**Ending one app's connection without writing code**

You run two apps, and a customer should stop being billed through just one of them. The Claude Console handles this case:

1. Open the app in question and go to its **Overview** tab.
2. Find the customer under **Linked customers**.
3. Choose **Unlink** from the row menu.

Only that app's Linked billing connection ends. Avoid the control with the same label on the User profiles page for this job, because it ends the profile's connections to every app you have. Linked billing is part of Claude Platform OAuth, currently a beta service.